Routing Rules is a Zoom Phone API tag with five operations, all concerning directory backup routing rules. Two work on the collection path, listing rules and adding one. The other three work on a single rule identified by `routingRuleId`, and they get, update or delete it. The Phone reference in the partner-built Zoom plugin (anthropics/knowledge-work-plugins) shows:

```
GET    /phone/routing_rules                   listRoutingRule
POST   /phone/routing_rules                   addRoutingRule
GET    /phone/routing_rules/{routingRuleId}   getRoutingRule
PATCH  /phone/routing_rules/{routingRuleId}   updateRoutingRule
DELETE /phone/routing_rules/{routingRuleId}   deleteRoutingRule
```